For a brewery's tasting-notes writer, a Python program on EC2, the missing piece is small: one function that returns a fresh proof of the instance's AWS identity whenever the Claude client asks for it.

In Workload Identity Federation for the Claude API, that function is the token provider. It calls AWS STS through boto3 and returns the signed OIDC token as a string:

```python
import boto3


def get_sts_web_identity_token() -> str:
    sts = boto3.client("sts", region_name="us-east-1")
    resp = sts.get_web_identity_token(
        Audience=["https://api.anthropic.com"],
        SigningAlgorithm="RS256",
        DurationSeconds=300,
    )
    return resp["WebIdentityToken"]
```

`region_name` is set because `GetWebIdentityToken` is available only on regional STS endpoints. `Audience` is a list that holds the Anthropic URL, the signing algorithm is `RS256`, and the requested duration is 300 seconds. The token sits under the `WebIdentityToken` key of the response. The function is passed to the Anthropic Python SDK as `identity_token_provider`.